**Splitting `webhook-signature` into candidates**

`webhook-signature` can hold several values separated by spaces, each shaped `v1,<base64>` in the standard base64 alphabet. An AI security server, which returns Inference hooks verdicts for a Claude Enterprise organization, splits the header and accepts the request when any candidate equals its own computed value under a constant-time comparison. In the Python below, `signatures` is the header text and `expected` is the server's `v1,`-prefixed signature as bytes. Each candidate is encoded because `hmac.compare_digest` raises on non-ASCII `str` input.

```python
return any(
    hmac.compare_digest(expected, candidate.encode())
    for candidate in signatures.split()
)
```